To get its instructions reused cheaply between requests, a car wash chain's text-message bot pads them with filler. The real content, covering prices, hours, and membership rules, runs to about 900 tokens, which was too short for Claude Haiku 4.5 to cache, so the developer bulked it up past 4,096.

Claude Haiku 5.5 makes the filler unnecessary. Its minimum cacheable prompt length is 512 tokens, down from 4,096 on Claude Haiku 4.5. A prompt that falls between those two numbers and sets `cache_control`, the marker that requests prompt caching, is cached on Claude Haiku 5.5 with no code change. The developer can delete the padding, leave `cache_control` on the 900-token instructions, and have them cached. A prompt shorter than 512 tokens is still below the minimum on Claude Haiku 5.5.